An agent that builds conference schedules juggles hundreds of speakers, rooms and conflicts over a very long run. On a fast model it makes poor early choices. On a stronger model the plans are good, but the organizer's software vendor pays the higher rate for every routine step.

The advisor tool on the Claude API targets this kind of long-horizon agentic workload. Launched in beta on April 9, 2026, it paired two models. A faster executor model did the bulk of token generation at executor-model rates, while a higher-intelligence advisor model provided strategic guidance mid-generation. The result was quality close to that of the advisor working alone.

The vendor makes the fast model the executor, the stronger model the advisor, and includes the beta header `advisor-tool-2026-03-01` in its requests.